An error thrown while your code inspects a session may trace back to a paused agent rather than to a bug in the request. When an agent is paused on a self-hosted Claude Managed Agents server, its sessions that haven't ended report their state as an object shaped like the agent's status, not as a string. The SDKs for Ruby, Rust, PHP, Java and C# can throw when that value is read. The field involved is `status`, written `Status` in Go and C#.